**Building a pre-flight check for Claude analytics date ranges**

A client of Claude Platform's Usage and Cost Analytics API can catch most bad ranges before sending anything. The API is in beta, and its two endpoints, `GET /v1/organizations/analytics/usage` and `GET /v1/organizations/analytics/cost`, share the same range rules. This plain Python helper encodes them.

```python
from datetime import datetime, timedelta, timezone

def check_range(start, end=None, bucket=None):
    now = datetime.now(timezone.utc)
    if start < datetime(2026, 1, 1, tzinfo=timezone.utc):
        raise ValueError("starting_at is before January 1, 2026")
    if start < now - timedelta(days=456):
        raise ValueError("starting_at is older than 456 days")
    if end is None:
        if bucket is not None:
            raise ValueError("ending_at is required with time_bucket_width")
        end = min(start + timedelta(days=31), now)
    longest = timedelta(hours=24) if bucket == "1m" else timedelta(days=31)
    if end - start > longest:
        raise ValueError("range is too long")
```

The first two tests guard `starting_at`, the inclusive start of the range. It has two lower bounds that apply together: January 1, 2026, and 456 days before now. On the wire it is an RFC 3339 timestamp with a UTC offset, such as `2026-09-01T00:00:00Z`, so pass timezone-aware datetimes to the helper.

The middle block mirrors how the API treats `ending_at`, the exclusive end. When it is omitted, the API uses 31 days after `starting_at` or the current time, whichever comes first. That default is unavailable once `time_bucket_width` (which splits rows into `1m`, `1h`, or `1d` UTC buckets) is set, because `ending_at` then becomes mandatory.

The last test caps the span. One request covers 31 days at most, and per-minute buckets shrink that cap to 24 hours.

One case is outside the helper's scope. Requests grouped by claude.ai project or project tag have their own limits on the range, the time bucket, and `ending_at`, so passing this check doesn't clear them.